**Q: My understanding is that the docx skill in claude-agent-sdk-demos treats redlining as optional, a nice extra Claude can always skip when editing. Have I got that right?**

No, it depends on the document. The skill's decision tree for editing existing Word files has three branches. For simple changes to your own document, Claude uses the "Basic OOXML editing" workflow, where OOXML is the XML format inside a .docx file. For someone else's document, the "Redlining workflow", which records edits as tracked changes, is the recommended default. For legal, academic, business or government documents, the skill marks the redlining workflow as required. So redlining is mandatory for those four kinds of document, and it is the recommended starting point whenever the file belongs to another person.